Network rules are the part of an @Claude identity profile that governs outbound network access. The `config-guide` skill of the `claude-tag-troubleshoot` plugin describes them as ordered allow/deny entries, matched on host, path, and port. The identity profile that holds them is a named, reusable bundle of policy, which can also carry credentials, GitHub repository permissions, plugins and an instructions addendum.